Hard-deleting a Claude project from the command line takes a project ID, a version header and a compliance API key, which travels as a Bearer token in the `Authorization` header. The project must have no attached chats, or a 409 comes back. With the ID in `$PROJECT_ID` and the key in `$ANTHROPIC_COMPLIANCE_API_KEY`, this curl command calls Delete project in Anthropic's Compliance API:

```bash
curl https://api.anthropic.com/v1/compliance/apps/projects/$PROJECT_ID \
    -X DELETE \
    -H 'anthropic-version: 2026-10-21' \
    -H "Authorization: Bearer $ANTHROPIC_COMPLIANCE_API_KEY"
```